Cache probes are written per project. A probe is the script that checks Claude API prompt caching by sending one representative request twice and printing the usage of both responses, and it is built as scratch code for the stack the project already uses. A Python service gets a Python probe, and a TypeScript service gets a TypeScript one. Each run is billed in real tokens and may execute the project's tools.